The Code Modernization Playbook from Anthropic explains why code modernization is so often postponed: organizations know it is the way forward, but the short-term cost of delaying more pressing projects is too steep to pay. The playbook presents agentic code modernization, meaning modernization carried out with agentic coding tools, as its answer, saying that teams do not have to choose between modernizing code and shipping their next feature.